The approval queue in a travel booking app keeps showing requests that no longer matter. Its developer assumed that a call awaiting a human answer stays alive until someone gives one.

That assumption fails in a Claude Managed Agents (beta) session with async tools, where the agent makes tool calls from scripts. Ending a script makes the server close that script's open calls, including those that wait on you. Cases in which the server ends a script include these:

* You interrupt the agent.
* The agent ends the script.
* The server can't resume the script.
* The thread's open scripts pass their memory limit.
* The session is at its budget and a rule at the cap ends the script.
* An error ends the scripts.
* A stop other than the budget fails a workflow run's thread.

Each closed call gets a result with `is_error` set to `true`, which the app can use to clear the request.